`{"role": "system", ...}` inside `messages` is the Claude API's form for operator instructions that show up after a conversation has started, for instance a mode switch or injected state. It is known as a mid-conversation system message and works only on models that support it. Appending one replaces the need to edit the top-level `system` parameter, which leaves the cached prompt prefix intact, and the appended instruction carries operator authority.

```python
{"role": "system", "content": "Terse mode enabled - keep responses under 40 words."}
```